Name collisions among skills in Claude Managed Agents (beta) leave both skills available. A repository skill, loaded from `.claude/skills` in a GitHub repository mounted on a cloud sandbox session, may share its name with an attached skill (one listed in the agent's `skills` array) or with a skill from a second mounted repository. Neither one hides or replaces the other. The agent is told about each of them, and each announcement carries that skill's own path.